**`cargo add anthropic --features bedrock`**

This command adds the Claude API Rust SDK, the `anthropic` crate, to a project with its Amazon Bedrock support switched on:

```bash
cargo add anthropic --features bedrock
```

`bedrock` is one example of a general pattern. Every cloud platform that the SDK supports has a Cargo feature of its own, so support is turned on platform by platform. Every one also has a dedicated client type, found under the `anthropic::platforms` module, and the crate's `src/platforms/<module>/mod.rs` shows how each is set up. The SDK is in beta, and a minor release can change its interface.